**Why a VPN or TLS inspection proxy can multiply sign-in tabs**

Corporate VPNs and TLS inspection proxies can break the browser step of an AWS SSO sign-in. For Claude Code users on Amazon Bedrock, this leaves the credentials expired. The next request that notices the expiry prompts another refresh attempt, which brings up an additional browser tab, and the cycle can repeat. The mechanism behind each new tab is Claude Code re-running `awsAuthRefresh`, a setting in its settings file.